**Slack conversations missing from the security server's logs**

A software consultancy is piloting an AI security server with its support team. The developer sees those employees' chats arriving for verdicts, but nothing from Claude Tag conversations in Slack, and nothing from a nightly script that calls Claude with an API key. He suspects a routing bug.

The cause is the pilot's scope. The consultancy's Claude Enterprise organization uses Inference hooks, which hold requests for the server's allow or deny verdict, and **Inspect** is set to **Only selected roles**. In that setting, only members set to **Custom roles** and assigned a selected role are inspected. A request with no member behind it isn't inspected at all, and both API key requests and Claude Tag conversations in Slack fall in that group.

The server's silence on this traffic is expected for as long as **Only selected roles** stays set.